**Context management: does Claude Platform have it, or is that all on me?**

Claude Platform has it. Context management is one of Claude's capabilities on the platform, and it appears in the Features overview, the page for browsing everything Claude can do. It sits there next to tools, structured outputs and more, so check that page before you plan to build something of your own.

A note on timing: if you have only just made your first API call, learn the Messages API patterns first, such as multi-turn conversations, system prompts and stop reasons. Every Claude integration uses them. The Features overview, context management included, is meant for exploring once those basics feel comfortable.